Marisol wrote a release script that pauses for a typed confirmation. When Claude Code runs it, nobody is there to type, so she wants the script to notice who launched it. So far she has inspected parent process names, which breaks often.

Claude Code v2.1.172 and later marks its own subprocesses with the environment variable `CLAUDE_CODE_CHILD_SESSION`, set to `1`. The mark appears in processes spawned by the Bash, PowerShell, and Monitor tools, in hook commands, and in status line commands.

```bash
if [ "$CLAUDE_CODE_CHILD_SESSION" = "1" ]; then
  echo "Launched by Claude Code; doing a dry run"
fi
```

One exception matters if she later moves this logic into an MCP server: stdio MCP server subprocesses don't get the variable, so the check would not detect Claude Code there.